"Inside Canva AI: Architecting an agentic system for tens of millions of users" is a session at Code w/ Claude 2026. In it, Danny Wu, Head of AI Products, walks through the architecture behind Canva AI, an agentic and conversational platform that leverages Claude. He covers the cost and reliability tradeoffs that come with operating at the platform's scale, which the session description gives as tens of millions of users a month. Wu also addresses what the team would do differently if it were building Canva AI from scratch today.